**Q: I'm new to the Anthropic Terraform provider and found something called `anthropic_federation_rule`. What is it for?**

It is a data source, meaning Terraform uses it to read an existing object. The object here is a federation rule: an authorization rule that binds an external OIDC (OpenID Connect) identity to Anthropic. Through the data source you can read attributes such as the issuer whose tokens the rule accepts, its match conditions and its target.

The provider is in public beta, and Anthropic warns that breaking changes may require updates to your configuration. Install it with `source = "anthropics/anthropic"`, the only official source address. A provider runs with access to your Anthropic credentials, so one installed from any other address could read them.